For an account of how a piece of code works, pitched at a junior engineer, Anthropic's plugin-dev plugin includes an example slash command in its command-development skill. Claude is told to give an overview, walk through the code step by step, describe inputs and outputs, note edge cases and show usage examples. The target can be a file path or a function, as `argument-hint: [file-or-function]` indicates, and it enters the prompt through `Explain @$1 in detail`. The command lives at `.claude/commands/explain.md` and is called `/explain`:

```
> /explain src/utils/cache.ts
> /explain AuthService.login
```